Creating a Claude project for a legal playbook, one that can be shared with a team, takes a few steps. Open Projects and click New project. Give it a name. If a Project coordinator switch appears, make sure it is off so that the project can be shared. Click Create project, then add the playbook files and write the project's instructions. From then on, start the related review chats inside that project. Sharing with other reviewers is available on Team and Enterprise plans.